# Questions and answers about Claude Code cloud sessions

**What makes a session a "cloud session"?**
The difference is where it runs. A cloud session is still a Claude Code session, but it executes on cloud infrastructure and not on your computer. Its code comes from your GitHub repositories.

**My project needs a database and a list of dependencies before anything runs. Who sets that up?**
Claude does, following your instructions. Before starting on the task, it runs whatever setup commands you have defined in the repository's configuration. Dependency installation, database setup and other initialization steps that the project needs all belong there.

**Does my task share a machine with my other tasks?**
No. Every task runs in complete isolation, on a virtual machine that exists only for that specific task.

**What protects that virtual machine?**
It comes with security controls, including restricted network access and protected credential handling.

**Should I move all my Claude Code work to the cloud?**
Not all of it. Certain tasks are well suited to running asynchronously in the cloud, meaning that Claude works independently and you review the result afterward. Other tasks are best run locally in Claude Desktop, your terminal or your IDE. A clearly specified change that needs no steering is a good cloud candidate. Exploratory work with unclear requirements fits a local session better, because you can refine the request as you learn.